Every Friday morning, a calendar reminder tells Hana, an engineering manager, to ask someone for a summary of the week. On weeks when she is travelling, the request is forgotten and no summary appears.

With Claude Tag in her team's channel and the tracker connected, Hana can replace the reminder with a routine, a piece of work that Claude performs on a schedule. Setup is one message, sent once in the team's channel, for example: "@Claude, post a digest of this channel's week every Friday." She does not need to repeat the request. Every week after that, Claude posts a digest built from the channel's threads and from the tickets and pull requests linked in those threads. The same setup message is where she sets the day, the time zone and the sections her team wants.